**I know `AnthropicFoundry` in Python accepts Entra auth, but what exactly do I hand it, and which URL goes into the token helper?**

Hand it a token provider built with two imports from `azure.identity`: `DefaultAzureCredential` and `get_bearer_token_provider`. Create the credential, then pass it to the helper along with the string `"https://ai.azure.com/.default"`:

```python
from anthropic import AnthropicFoundry
from azure.identity import DefaultAzureCredential
from azure.identity import get_bearer_token_provider

credential = DefaultAzureCredential()
token_provider = get_bearer_token_provider(
    credential,
    "https://ai.azure.com/.default"
)

client = AnthropicFoundry(
    azure_ad_token_provider=token_provider,
    resource="my-resource",
)
```

The helper's return value is what goes into `azure_ad_token_provider`, and `resource` names your Foundry resource. A client built this way in the Anthropic Python SDK authenticates to Foundry with Azure AD (Microsoft Entra) in place of an API key.